**Q: I'd like to run `/productivity:update` often, but I'm nervous about it filling my task list behind my back. It's supposed to ask first, isn't it?**

Yes. The notes of the productivity plugin's `update` skill, in anthropics/knowledge-work-plugins, instruct Claude: "Never auto-add tasks or memories without user confirmation". They also say that links to external sources are preserved when available. On frequency, the skill describes itself as safe to run frequently because it only updates when there is new information. One more note covers the deeper mode, which scans chat, email, calendar and docs: `--comprehensive` always runs interactively.